**Q: I'm new to the TRES Finance plugin for Claude Code. When it lists possible matches between my blockchain transactions and ERP invoices, what can I do if the right one isn't in the list?**

Type `more`. In Step 4 of the `tres-invoice-bill-matching` skill, Claude is told to prompt: "Pick a number, or type `more` to widen the search (give me a contact name, date, or amount to focus on)." On `more`, it queries again with looser windows or with your hints, such as a contact filter, a wider date range or an amount range, and presents a fresh list. Picking a number captures the chosen `(subTxId, invoiceOrBillId, entityType)` and moves on to configuring the payment account. Saying "none of these" ends the step with: "OK, no match made. Tell me when you have more info."